**How do I revoke Anthropic's access to our EFS S3 bucket, and does the data inside go away when I do?**

For a customer-owned Amazon S3 bucket used with Enterprise Frontier Safeguards (EFS, in beta), you revoke access by removing the bucket's IAM roles. Use the tool that created them: CloudFormation, Terraform, or your own tooling, in which case you delete that bucket's IAM roles directly. Do this last, after the delete of the External Storage (Anthropic's record of the bucket) finishes.

Revoking access doesn't clear the contents. Sealed Safety Data remains in the bucket until you delete it. If the bucket holds Transcripts and Safety Cases, its lifecycle rules go on expiring those files until you change the rules.